**Staging and production both run on Google Cloud and both call Claude through Workload Identity Federation. I was going to share one rule between them to keep things tidy. Any reason not to?**

Revocation is the reason. A federation rule is what lets a Google-signed identity token be exchanged for a short-lived Claude API access token. Give each environment its own rule, and you can revoke staging's without affecting production, or the reverse. You don't need a second federation issuer for this. The one registered for `https://accounts.google.com` covers Cloud Run, Compute Engine, Cloud Functions, App Engine and GKE with Workload Identity, and rules are how you tell workloads apart.